**Did Claude Desktop get a way to pass files to MCP servers at some point? When was that?**

Yes. On December 16, 2026, Anthropic announced file transfers with managed Model Context Protocol (MCP) servers for Claude Desktop on third-party (3P). The change works in two directions. Claude Desktop on 3P can send files to the HTTP servers among an organization's managed MCP servers, and it can save the files that those servers return. The announcement appeared in the claude.com changelog under the title "You can now send and save files with managed MCP servers," and it was listed for the IT and admins department.